**Recovering an MCP tunnel when Argo CD stops at setup**

A Claude Enterprise MCP tunnel whose Argo CD sync failed during setup is recovered in three stages: fix the cause, clear the leftovers, and sync again. The order matters, because the cleanup deletes the log that explains the failure. That log comes from `kubectl -n mcp-tunnel logs job/mcp-tunnel-setup`. Once its error is corrected, one command clears the leftover objects, selecting them by the name `mcp-tunnel-setup`:

```bash
kubectl delete job,sa,role,rolebinding,netpol -n mcp-tunnel \
  --field-selector metadata.name=mcp-tunnel-setup
```

These commands assume the install name `mcp-tunnel`; use your own install name if it differs.